`actor` is the Usage and Cost Analytics API (beta) dimension that records who a request is attributed to. It can be a user, a service account, or a federated cloud identity, meaning an AWS or Google Cloud principal for organizations that reach Claude through their cloud platform. If none of these is behind the request, the API key itself is the actor. Grouped rows carry `actor` as an object whose `type` states the kind, and usage with no attributable identity shows `actor: null`.